AgentPhone is a connector listed in the Claude marketplace under the tagline "Phone numbers for AI Agents". A connector gives Claude access to an outside service through a set of tools, and the service in this case is telephony: AgentPhone gives AI agents their own phone line. The marketplace entry includes an "Add to Claude" link for bringing it into Claude.